The Brightcove MCP server, which connects Claude to a Brightcove video account, has two prerequisites: an MCP client that supports remote servers with OAuth, and a Brightcove account with the MCP server enabled. Users sign in through OAuth 2.0. After sign-in, every action that the server performs runs under the permissions of the user's Brightcove account.